**Q: A colleague told me Grasp's database has over 100 million companies in it. That sounded high to me. Is that really what they claim?**

Yes, your colleague quoted it correctly. Grasp's listing in the Claude marketplace gives three figures for its coverage: 100m+ companies, 500k+ buyers and 500k+ deals. Grasp is a connector that brings private-market data into Claude, and the listing calls its database "the most exhaustive private-market database," with "data straight from the source." Both the numbers and the superlative are claims made in Grasp's listing. Note that the 100m+ figure applies only to companies. Buyers and deals are each listed at 500k+.